An IT manager at a regional wholesaler has protected his systems with measures that make an intruder's work slower and more tedious. Now that the company is deploying its first AI agents, he assumes those measures count as basic security.

Anthropic's guide "Zero Trust for AI Agents" says they no longer do. Its entry tier, Foundation, represents minimum viable security, and the guide states that the floor of that tier has been raised: "friction-only controls no longer qualify." The reason it gives is that AI-accelerated offense has compressed exploitation timelines.

Two Foundation requirements show the higher floor. Agent identifiers must now be cryptographically rooted, because unique identifiers alone are a labeling exercise. Static API keys and shared service-account passwords are no longer a legitimate entry point, and short-lived, narrowly scoped tokens issued by an identity provider are the new baseline.